By mid-afternoon, a rep at an HR software company has lost track of which email threads still need an answer from her. Anthropic's business development team handles this with an inbox skill in Claude, described by rep John Albert in an August 7, 2026 article. The skill runs every hour. Each time, it scans a rep's inbox, finds every thread the rep needs to answer, and drafts a reply. The rep then reads the draft, edits it, and sends it; the skill leaves the sending to the person. Albert calls it the heaviest workflow built on the team's sales knowledge base, the document of commonly received questions and best answers that Claude reads before drafting replies.